**Q: I'm scoping some work and want a sense of size. I assumed Zoom's SCIM2 API is pretty small, maybe around a dozen calls. Is that about right?**

That estimate is close. The SCIM2 reference in the Zoom Plugin for Claude, found in Anthropic's knowledge-work-plugins repository, counts 11 endpoint operations in the Zoom SCIM2 API. An operation here is one HTTP method on one path. The 11 operations are spread over 4 path templates and organized under 2 tags, the labels that group related operations. The Group tag holds 5 operations and the User tag holds 6, so user management has one more call than group management.